The Claude product an organization uses decides which credential it creates for the Compliance API. When the key is made in the Claude Console, an organization admin creates it and it is a Console Admin API key. When the key is made in claude.ai, its creator is a primary owner or organization owner, and the result is called a Compliance Access Key. Those are the API's two key types.